Wei, a platform engineer at a travel startup, reaches Claude through Google Cloud (Anthropic managed). He needs to check which Message Batches his team has created and is unsure where the project and workspace belong in the request.

For the List Message Batches endpoint (`GET /v1/messages/batches`, beta API reference) on Google Cloud (Anthropic managed), both go in the URL, and a gcloud access token serves as the bearer token:

```bash
curl https://claude.googleapis.com/v1/projects/$ANTHROPIC_GOOGLE_CLOUD_PROJECT/locations/global/workspaces/$ANTHROPIC_GOOGLE_CLOUD_WORKSPACE_ID/invoke/v1/messages/batches \
    -H 'anthropic-version: 2026-10-21' \
    -H "Authorization: Bearer $(gcloud auth application-default print-access-token)"
```

The host is `claude.googleapis.com`. The path names the project, the `global` location and the workspace ID, then continues with `invoke/v1/messages/batches`. The shell runs `gcloud auth application-default print-access-token` and places its output in the `Authorization` header. Wei gets the Workspace's batches, most recently created first.